**An illustrative earnings cycle with the equity-research plugin**

The equity-research plugin in Anthropic's Claude for Financial Services repository handles coverage and publishing. The sequence below shows one way an analyst might order its skills, with two Excel skills borrowed from the financial-analysis core plugin. Slash commands are actions the analyst triggers explicitly.

**Before coverage begins.** The idea-generation skill (`/screen`) handles stock screening and idea sourcing, and sector-overview (`/sector`) produces industry landscape and thematic reports.

**At launch.** Typing `/initiate` calls initiating-coverage for an institutional-quality initiation report. From then on, thesis-tracker (`/thesis`) maintains and updates the investment thesis.

**Ahead of results.** Upcoming catalysts across coverage are tracked by catalyst-calendar through `/catalysts`. Pre-earnings scenario analysis and key metrics come from earnings-preview (`/earnings-preview`).

**When new data arrives.** The clean-data-xls skill in financial-analysis, which has no slash command, normalizes and cleans tabular data in Excel. The analyst runs `/model-update` so that model-update brings the new data into the financial model. A check with `/debug-model` calls audit-xls, also from financial-analysis, which traces formulas, detects hardcodes and performs balance checks.

**After the report.** The earnings-analysis skill (`/earnings`) drafts the post-earnings quarterly update report, and morning-note (`/morning-note`) prepares morning meeting notes and trade ideas.

The repository states that nothing in it constitutes investment advice and that users must verify outputs themselves.